**Work left to your driver and infrastructure**

Each browsing session needs its own container or VM. The network around that container needs rules that stop traffic the driver never observes. The driver needs to inspect the requests the browser makes. None of this comes from the SDK when you run Claude with the browser toolset, which is in beta for Python and TypeScript. These tasks are isolating the browser host, putting egress policy on the container, and intercepting requests, and they make up three of the toolset's six safety steps.